**The `analytics-usage-cost-2026-08-24` beta header**

`analytics-usage-cost-2026-08-24` is the beta header for reports by project and project tag in the Usage and Cost Analytics API on Claude Platform. These reports group or filter an organization's usage and cost by project or by project tag, and the feature is in beta. Anyone who calls it through an SDK or the `ant` CLI and runs into a problem should begin troubleshooting by confirming that the latest version of that tool is installed.